A single cited report on a question, drawn from many sources, is something Claude Code can produce with a bundled workflow. Web searches go out from several angles, the sources found are fetched and checked against each other, each claim is voted on, and claims that fail cross-checking are removed. The command is:

```text
/deep-research <question>
```

It depends on the WebSearch tool being available and on access to dynamic workflows, which covers all paid plans (turned on in `/config` for Pro), the Anthropic API, Amazon Bedrock, Google Cloud's Agent Platform and Microsoft Foundry.